To learn where an organization's security controls stand now, query the Security posture results endpoint in Anthropic's Compliance API, and expect that a control named in an activity may be missing from its response. History from the Activity Feed has holes. Attestation changes that predate the start of recording for the organization, or that happened with the Compliance API turned off, never get an activity afterward, and rarely any kind of change is skipped.